**Footer of a Claude for Manufacturing artifact**

The footer is the closing component of an HTML artifact built in the Claude for Manufacturing house style. `shared/artifact-style.md` describes it as quiet and small, set in the `--text-xs` text-size token. Its content names the skill that produced the page. In the pattern below, that skill is `data-consolidate`:

```html
<footer class="page-footer">Generated by <strong>data-consolidate</strong> — Manufacturing</footer>
```